**When a variant document is already there**

After a partial batch or a re-run, `design-space-explore` in the claude-for-manufacturing plugin may find a variant document whose name and parameter values match one it was about to create. In that case the existing document is measured instead of being created a second time. The variant manifest contract gained a way to record this in version 4: the row's `status` is set to `reused_existing`.

```yaml
status: reused_existing
```